# Decision guide: directory connector or custom connector in Claude

Claude users can get a connector in two ways: choose it from the Connectors Directory, Anthropic's catalog of connectors, or add it by URL as a custom connector.

**The connector you need isn't in the directory.** Add it as a custom connector if you have its URL. Developers aren't required to list their connectors, and directory connectors and custom connectors use the same technology. A connector you add this way is one that Anthropic hasn't reviewed.

**The connector is listed, and you also have its URL.** Both routes work. A URL can be added as a custom connector whether or not the connector appears in the directory.

**The listing says Community, and you hope the label limits what its tools can touch.** It doesn't. Community means that Anthropic screened the connector but hasn't reviewed it in depth. After you connect it, its tools have the same capabilities and access as those of any connector you grant.

**You're unsure whether to connect at all.** For any connector built by someone other than Anthropic, three checks apply whatever the label and whichever route you take:

- Ask whether you trust the developer or organization behind the server. Connect only if you do.
- During authentication, read the requested permission scopes carefully, since they describe the access being asked for.
- After connecting, watch for unexpected changes in how the tools behave.